Suppose every request gets split into an identical set of subtasks, no matter what the input says. An LLM that plans the breakdown at runtime has nothing left to decide in that situation. The orchestrator-workers pattern, in which a central LLM picks subtasks for worker LLMs, is therefore the wrong fit. According to the Claude Cookbook's "Orchestrator workers" recipe (December 19, 2024), the right choice for unchanging subtasks is pre-defined parallelization.